An `fdrl_` ID, sent as `federation_rule_id` in a Workload Identity Federation token exchange, can fail in two ways. A malformed ID returns `400 invalid_request_error`, as does a request missing a required field. An ID that does not exist, is archived, or is not authorized for the JWT returns one shared `401 authentication_error`, which prevents enumeration. When a `401` has no matching entry in the Claude Console's authentication history, Anthropic usually did not recognize the ID. Confirm it in the Console and check that the rule is not archived.